A developer at a small logistics firm is building a bot that fills in shipping forms, and she needs to turn raw desktop captures into something Claude can click on reliably. Anthropic's May 13, 2026 article "Best practices for computer and browser use with Claude" gives her a quick-reference Python function, `prepare_screenshot`. It resizes the capture with PIL's `Image.LANCZOS`, saves it as PNG, and returns the base64 string together with the display width and height. Resizing first matters because the API internally downscales images that exceed its limits. She can pick a fixed 1280x720 (simple, reliable) or `compute_max_api_fit`, the article's helper for the largest size within the limits (maximizes fidelity).

```python
from PIL import Image
import base64
import io

def prepare_screenshot(screenshot: Image.Image, native_w: int, native_h: int) -> tuple[str, int, int]:
    # Option A: Fixed 720p (simple, reliable)
    display_w, display_h = 1280, 720

    # Option B: Max API fit (maximizes fidelity)
    # display_w, display_h = compute_max_api_fit(native_w, native_h)

    resized = screenshot.resize((display_w, display_h), Image.LANCZOS)

    buffer = io.BytesIO()
    resized.save(buffer, format="PNG")
    b64 = base64.standard_b64encode(buffer.getvalue()).decode()

    return b64, display_w, display_h
```